A support lead named Tomasz wants to know what colleagues have said in Slack about customers being charged twice. He isn't sure of the wording: some may have written "double billing," others "duplicate invoice."

The `find-discussions` command in the partner-built Slack plugin, part of Anthropic's knowledge-work-plugins repository, sets an order for this kind of search. It tells Claude to look for matching messages with the `slack_search_public` tool and to phrase the topic as a natural language question first. That first pass aims at semantic results, meaning matches by meaning.

A second pass is conditional. If the semantic results are sparse, Claude is told to follow up with a keyword search built from key terms in the topic. For Tomasz's billing topic, the question-style search comes first, and the keyword search follows when that first search returns little.